**The lockout sequence for a Claude Enterprise member**

The lockout sequence keeps a person out of a Claude Enterprise organization and closes what they already have open. It runs as follows:

1. Sign the person out of your identity provider.
2. Sign them out of Claude (signing a member out everywhere through the Admin API is in beta).
3. Remove them from the organization or, if the organization requires single sign-on, disable their identity provider account.

Step 3's account disabling is not sufficient alone, because sessions that are already open might survive it.